A beekeeping cooperative's app has two Claude Managed Agents (beta) agents on the older `coordinator` multiagent type. The harvest planner lists two helper agents plus an advisor, a model that the primary thread consults mid-turn. The label writer lists only the advisor. The maintainer wants both to stop asking for advice.

Each needs a different update. For the harvest planner, send its `multiagent` block again, still of type `coordinator`, with the helpers kept in `agents` and the advisor entry taken out. For the label writer, whose `agents` list held nothing else, send:

```json
{"multiagent": null}
```

Neither agent should get `{"type": "multiagent_20261001", "advisor": {"type": "disabled"}}`. On a `coordinator` agent that is a change of type, which replaces the block: `agents` is dropped, and `subagents` and `workflows` take their defaults, which are on.